A backend developer has two changes waiting: a typo fix in an error message and a large rework of the billing module. He wonders whether an automated reviewer will treat them alike, and how long he should expect to wait. Code Review in Claude Code scales with the pull request (PR). Large or complex changes get more agents and a deeper read, while trivial ones get a lightweight pass, so the billing rework would draw the heavier treatment and the typo fix the lighter one. On timing, Anthropic says that, based on its testing, the average review takes around 20 minutes. That figure is an average across reviews, which he can use as a rough guide when planning his afternoon.